**Q: It's just a help-desk bot in our mobile app, built on the Claude API. We aren't reselling anything. Are user profiles even relevant?**

Yes, a support chatbot that your app's users talk to is a case that user profiles are meant for. Reselling API access is only one way to have "end customers," the term for customers who use Claude through your product or platform. The people chatting with your bot are end customers too, and their requests arrive under your organization because you make the API calls. Without user profiles, one user's activity can lead to a restriction or ban on the whole organization. User profiles let Anthropic tell each user's traffic apart, so a restriction or ban can apply to one profile.